A designer on a slide-outline generator drafts a tooltip for the button that lets companies pay for AI usage through their own Claude organization: "All of your organization's settings come along." An engineer flags it before release.

The button sets up Linked billing, a beta feature of Claude Platform OAuth. It moves the charge to the customer, while the request still runs in the app developer's organization under the developer's data retention and encryption keys. Four customer-side arrangements don't apply to these requests: zero data retention (ZDR), a business associate agreement (BAA), customer-managed encryption keys (CMEK), and the IP allowlist. The tooltip should say so. The product team should also hold back Linked billing from any customer that needs HIPAA, FERPA, or customer-managed encryption key coverage for this usage.